**Does it matter how Claude Code is accessed?**

*We're a Claude Enterprise organization and may route some Claude Code use through Amazon Bedrock. I assume the Claude Enterprise Analytics API reports Claude Code activity however people connect. True?*

That assumption fails for Bedrock. If your organization uses Claude Code through Amazon Bedrock, the Claude Enterprise Analytics API does not return Claude Code activity for that usage. This is a known limitation of the API.

Take it into account before the move. Any report you build on this API will be missing the Claude Code work that goes through Bedrock, so a developer who appears to have no Claude Code activity might be using it there. Label such reports as excluding Bedrock usage.